An endpoint that works one way now may work differently later, a parameter may be altered, and behavior that an application relies on may shift. These are stated conditions of the Claude Platform OAuth beta. A team deciding whether to put a "Sign in with Claude" or "Link your Claude organization" button in front of live users should weigh Anthropic's caution that the service might be unsuitable for production.